`CMA_MAIL__HOST`, `CMA_MAIL__PORT`, `CMA_MAIL__FROM`, `CMA_MAIL__RECIPIENTS`, `CMA_MAIL__USERNAME`, `CMA_MAIL__PASSWORD` and `CMA_CONSOLE__URL` are the environment variables for the email settings of a self-hosted Claude Managed Agents server. Each one matches a dotted setting name such as `mail.host` or `console.url`: the name is uppercase, it begins with `CMA_`, and two underscores stand where the dot was. On Docker Compose and Kubernetes, the password goes in the environment and every other email setting goes in the settings file.